A reporter covering technology for charities is checking what outside backing a young fundraising company has earned. She needs program names and any amount invested.

Anthropic's case study gives these details for Kindora, the platform co-founded by Justin Steele that uses Claude to match nonprofits with funders. Kindora was accepted into three accelerators. They are the AWS/Deloitte Social Entrepreneur Accelerator, the Blackbaud Social Good Startup Program and Camelback Ventures.

The investment figure she can report belongs to the last of these: Camelback provided a $50,000 SAFE Note investment. The acceptances were reported together with Kindora's count of 328 nonprofits on its platform and monthly signups that roughly doubled from January through March 2026.